"Find and fix" is the part of Anthropic's workshop "Cyber at the Frontier, Level 1" in which participants take one flaw from scan to draft fix. They walk through the Claude Security plugin in a guided simulation that runs in a browser. Along the way they read the plugin's checked findings and review a draft fix, which a person approves.